**`sandbox_path` resource (`BetaManagedAgentsSandboxPathResource`)**

A `sandbox_path` resource names a folder or file that the sandbox of a Managed Agents session (beta) on Amazon Bedrock already holds. Nothing is mounted for it, and the path is not checked to exist. In the session response, `path` is the absolute path, and `is_output` is a boolean that marks a place for finished work. `description` states what the path holds and `instructions` states how the agent should use it, each null if unset. The object also has `id`, `created_at` and `updated_at`.